A platform administrator already has a Zoom app that authenticates server to server. He points it at Zoom's whiteboard MCP server, sees the catalog of tools come back, and is about to tell his team that the setup is finished.

That result proves less than he thinks. According to the `zoom-mcp/whiteboard` skill in the Zoom plugin in anthropics/knowledge-work-plugins, S2S OAuth can reach the Whiteboard MCP gateway and complete `tools/list`, the call that returns the available tools. Actually executing a tool is a different matter and must be validated separately for his app and its Whiteboard scopes.

The skill's practical rule is to start with user OAuth for Whiteboard MCP unless the S2S app has already been proven to mint and execute with the required Whiteboard scopes. He has only seen the listing succeed, so user OAuth is his starting point.